**Code review: caching a PDF for repeated questions to Claude (Python SDK)**

The service under review downloads one PDF and asks `claude-opus-5-6` many questions about it through the Claude Messages API. The author added prompt caching, the feature that improves performance on repeated queries, and submitted this content list:

```python
content = [
    {"type": "text", "text": question},
    {
        "type": "document",
        "source": {
            "type": "base64",
            "media_type": "application/pdf",
            "data": pdf_data,
            "cache_control": {"type": "ephemeral"},
        },
    },
]
```

**Comment 1: move `cache_control`.** It belongs on the `document` block itself, level with `type` and `source`. Here it is nested inside `source`.

**Comment 2: swap the order.** The PDF should come first and the question second. Putting PDFs before text is a best practice for PDF requests.

**Comment 3: check page references.** Some questions cite pages. They should use logical page numbers, the ones shown in a PDF viewer.

The revised version, including the download step, reads:

```python
import base64
import anthropic
import httpx2

pdf_data = base64.standard_b64encode(
    httpx2.get(pdf_url, follow_redirects=True).content
).decode("utf-8")

content = [
    {
        "type": "document",
        "source": {
            "type": "base64",
            "media_type": "application/pdf",
            "data": pdf_data,
        },
        "cache_control": {"type": "ephemeral"},
    },
    {"type": "text", "text": question},
]

client = anthropic.Anthropic()
message = client.messages.create(
    model="claude-opus-5-6",
    max_tokens=1024,
    messages=[{"role": "user", "content": content}],
)
```

`pdf_url` and `question` come from the caller. If the service later reads from disk, the encoding step becomes `base64.standard_b64encode(f.read()).decode("utf-8")` on a file `f` opened with `"rb"`.